# Test plan for a retry builder that redeems fallback credit

The component under test takes a refused Claude Messages API request and builds a retry for a permitted fallback model. It uses fallback credit (beta header `fallback-credit-2026-07-01`), in which the refusal's token is sent back as `fallback_credit_token` so that previously cached content is billed at the read price. Our builder passes the token as a plain string. In that default form, a token that fails makes the API answer with a 400 error.

**Case 1: unchanged content.** Compare the retry with the refused request. The prompt, the tools and the thinking blocks must be identical. Fail the test if the builder rewords the system prompt, removes a tool definition or strips thinking blocks.

**Case 2: the permitted addition.** When the refusal's `fallback_has_prefill_claim` is `true`, the builder may append the refused `content` as one final assistant message so that the second model continues it. Check that tool calls without results are left out and that trailing whitespace is trimmed.

**Case 3: no `fallbacks`.** Assert that a retry with the token never sets `fallbacks`. The two can't appear on the same request.

**Case 4: no `resumption`.** Assert that the builder never attaches the token to a request that turns on `resumption`, the Resumable Messages setting. Such a request isn't allowed to send `fallback_credit_token`.

**Case 5: rejected token.** Simulate the 400 response and confirm that the calling code catches it and chooses a next step, rather than letting the error reach the user.

**Case 6: timing and header.** Confirm that the beta header is present on both requests and that the retry leaves within 5 minutes.